Mid-Ohio Food Collective, the Ohio food bank behind the FreshTrak platform, runs one of the largest software and data teams in the charitable food system, according to Anthropic's case study. That team builds with four Anthropic products: Claude Code, Claude Tag, Claude Design and the Claude Developer Platform. The case study says the Food Collective maintains a team of this size to keep pace with FreshTrak's use across the country.